**Q: I came across a folder called month-end-closer in Anthropic's financial-services repo on GitHub. What is it for?**

It is the Month-End Closer managed-agent template, found at `managed-agent-cookbooks/month-end-closer` in anthropics/financial-services. The agent covers three parts of the month-end close: accruals, roll-forwards and variance commentary. The directory is the Managed Agent cookbook for `POST /v1/agents`, meaning a deploy manifest that a platform team uses to run the agent as a Claude Managed Agent behind its own workflow engine. The same agent also ships as the `month-end-closer` Cowork plugin, which analysts install. The template references the canonical system prompt and skills from that plugin, so both surfaces run the same agent with the same skills.